M&A due diligence, divestitures and other secure financial transactions are the uses that Intralinks' listing on the Claude marketplace gives for the company's dealmaking platform. The listing calls that platform AI-enabled, and its name is DealCentre AI. Claude reaches it through the MCP server published on the marketplace under the title Intralinks DealCentre AI.